Developers preferred complete, usable outputs to a model that kept asking for confirmation, and Postman's team noted this when it compared multiple model providers. The comparison measured output quality on development and coding tasks. According to Anthropic's case study on Postman, Claude stood out on this single-shot performance and consistently gave the best results, especially in code generation. The model Postman made the default choice in its Agent Mode assistant after evaluation was Claude Opus 4.6.